"Which of these containers can change files on my disk?" asks the developer of a pottery studio's kiln-scheduling tool, who was about to make the whole deployment folder world-writable to be safe.

A narrower fix exists. In the programmatic-access Docker Compose install of MCP tunnels on Claude Platform (research preview), the `setup` service, which provisions the tunnel, mounts `data/` writable. The proxy service, `mcp-proxy`, gets both of its mounts read-only:

```yaml
setup:
  volumes:
    - ./data:/data
mcp-proxy:
  volumes:
    - ./config/mcp-proxy.yaml:/etc/mcp-gateway/config.yaml:ro
    - ./data:/data:ro
```

The containers run as the non-root UID `65532`, and that user needs write access to `data/`. Handing over ownership of this single directory does it:

```bash
mkdir -p mcp-tunnel/{config,data}
cd mcp-tunnel
sudo chown 65532:65532 data
```

He runs these commands before provisioning the tunnel.